A designer at a meal-kit subscription company wants every login option to match the brand's green palette and rounded serif typeface. The site is adding a "Sign in with Claude" option through Claude Platform OAuth, a beta service, and she plans to recolor that button and shrink its logo.

Most of that plan falls outside what the Claude button allows. For both the sign-in button and the Linked billing button, which share one design, a developer may change two things about the look: the size, and whether the light or the dark version appears. The font, the colors, and the size of the logo relative to the words stay as Anthropic specifies them.

Her real options are to pick whichever of the light or dark buttons sits better on the green page, and to scale the whole button so that it lines up with the other login choices.